Back from a week of leave, a product marketing manager named Tomás is about to type "tell me what I missed at work" into Claude. His Slack, Google Drive and Gmail are already enabled in Settings > Connectors, but he isn't sure what else his request should say.

A request to Claude for a company newsletter has three parts. Tomás states which week to summarize, points to the channels or topics that matter most, and asks for an interactive publication with data visualizations that show data and trends. For example:

```
Create a weekly digest for Oct 14-20 for my company.

Pull information from relevant channels in my Slack, such as
#product-updates and #company-announcements.

Make it an interactive publication and include data visualizations
showing data and trends.
```

The dates set the period that Claude covers, and the named channels tell it where Tomás's priorities lie.